An engineering manager at a ticketing company notices something odd. A colleague tried to give Claude access to a new set of repositories in the #checkout-team channel and was refused, yet the same colleague edited an existing set without trouble.

Both results are correct under Claude Tag read-only mode, the organization setting that limits manual changes in claude.ai and Slack. The sets are Claude Tag Bundles, which grant Claude access to things such as repositories. While the mode is on, a person cannot attach a Bundle or detach one. Editing what a Bundle holds is an exception, so it remains possible.

Because of that exception, the pipeline calling the Claude Tag API (beta, Claude Enterprise only) should compare each Bundle's repositories, plugins, credentials, and domains with what it set. That catches some of these edits.